SDK middleware is the means of reading response headers when you use the beta helper `client.beta.messages.toolRunner()` in the Anthropic TypeScript SDK. The usual `.asResponse()` call, which returns the raw `Response` from `fetch()`, is unavailable on this helper. It works on an `APIPromise`, the promise most SDK methods return, and the tool runner doesn't return that type.